Nadia, a policy analyst, is getting a replacement laptop on Friday. She has months of work in the Claude desktop app and has started copying pieces of it into documents by hand so that she doesn't lose them.

Claude for Government has a setting for this move. Release 2026.11.17.1 added **Export and import between computers** to the Config page. It lets members move their Claude Desktop data to another computer in a zip file.

Two conditions apply. The setting is off by default, so Nadia has to ask an administrator to turn it on. It also works only on Claude Desktop 6.6395.0 or later, so she should check the app version. With both in place, she can export the zip file from the old laptop and import it on the new one.